**Q: We're setting up Claude.ai and Claude Cowork on an Enterprise plan, and I'm curious how much say we get over how long conversations are kept. Can we set that ourselves, and how short can it go?**

Enterprise plans support custom data retention for both Claude.ai conversations and Claude Cowork sessions, according to the CIO FAQ in Anthropic's Claude for legal adoption roadmap.

On the minimum, the FAQ's answer about Zero Data Retention (ZDR) gives a figure: custom retention windows for those two surfaces are configurable down to 30 days. That answer also says ZDR does not apply to Claude.ai or Cowork, because they are stateful products that need server-side storage. The FAQ's separate retention answer words it differently, describing custom data retention "including zero-retention configurations."